A freelance developer has to add a convenience method to a class in anthropic-sdk-python, and the class sits in a file that the code generator produces. She would like an existing case to copy from.

The repository's CLAUDE.md points to two: `AsyncWork.poller` and `AsyncWork.worker` in `resources/beta/environments/work.py`. Both are whole hand-written methods placed after the generated ones, and both keep their imports from `lib/`, the hand-written `src/anthropic/lib/` directory, inside the method body. CLAUDE.md gives them as examples of additions to a generated file that are usually fine: new generator output is merged with hand edits, and it is changes to the generator's own lines that are likely to conflict. She puts her method after the generated ones, with its `lib/` imports inside it.